After uploading her app's folder to a Claude Code project, Mei noticed that the dependency directory and several hidden configuration files were missing. She also wondered how many more folders she could attach.

Both points are set by the upload rules of Claude Code Projects, the public beta in which Claude runs a thread for each task. When a folder is uploaded, hidden files and `node_modules` are not added, so what Mei saw is expected.

A project holds up to 10 folders, counting uploaded folders and Google Drive folders together. With seven uploaded folders and three Google Drive folders, Mei would be at the limit. Single files do not count toward it, so she can still add individual documents in the project's **Context** tab after her ten folder slots are used.